**Troubleshooting: the Claude Console won't let you attach a customer-managed key**

Customer-managed encryption keys (CMEK) are keys held in your own key management service that Anthropic uses to protect a workspace's data. When the controls for them are missing from the Claude Console, or an attachment is refused, look for your symptom below.

*Symptom: there is no Encryption keys section.* Open the Data retention page and choose **Organization** in the dropdown menu at the top. If the section still does not appear, one of two things is true: your role doesn't include it, or CMEK isn't turned on for your organization. Turning it on is done by your Anthropic account team.

*Symptom: a workspace shows no Encryption key setting.* That setting exists only on a workspace that retains data. Select **Standard data retention** for the workspace, then return to set the key.

*Symptom: the attachment is rejected with this message.*

```text
CMEK keys can only be attached to workspaces in this organization that have inference data retention enabled.
```

The message tells you that your organization is on legacy zero data retention (Legacy ZDR). A key can go only on a workspace that retains data, so move the workspace to **Standard data retention** before you try again.

The last two symptoms share a cause and a remedy, since both come down to whether the workspace retains data. The first is different: it depends on the dropdown selection, your role, and whether the feature is on for the organization.